An AI news site wants two things from one model card PDF: the answer to a pointed question and a list of takeaways. The developer's draft downloads and encodes the file twice, once per task.

Encoding it once is enough. Several entries of one Message Batches API call can reuse the same base64 string, each with its own prompt and its own `custom_id` to tell them apart. In Python, with `pdf_data` already encoded:

```python
import anthropic

prompts = {
    "my-first-request": "Which model has the highest human preference win rates across each use-case?",
    "my-second-request": "Extract 5 key insights from this document.",
}

client = anthropic.Anthropic()
message_batch = client.messages.batches.create(
    requests=[
        {
            "custom_id": custom_id,
            "params": {
                "model": "claude-opus-5-6",
                "max_tokens": 1024,
                "messages": [
                    {
                        "role": "user",
                        "content": [
                            {
                                "type": "document",
                                "source": {
                                    "type": "base64",
                                    "media_type": "application/pdf",
                                    "data": pdf_data,
                                },
                            },
                            {"type": "text", "text": prompt},
                        ],
                    }
                ],
            },
        }
        for custom_id, prompt in prompts.items()
    ]
)
```

Every entry carries its own `document` block. The batch runs asynchronously, and both answers are retrieved once processing ends.